**Q: I'm starting two header files for a Zoom Windows SDK project, one for auth events and one for the renderer. What should each inherit from and include?**

A: Templates for both appear in the build-errors guide of the Zoom plugin, in Anthropic's knowledge-work-plugins repository. The auth event listener derives from `IAuthServiceEvent` and includes `<windows.h>`, `<cstdint>` and `<auth_service_interface.h>`. The renderer delegate derives from `IZoomSDKRendererDelegate` and includes `<windows.h>`, `<cstdint>`, `<rawdata/rawdata_renderer_interface.h>` and `<zoom_sdk_raw_data_def.h>`. Each header also has the line `using namespace ZOOM_SDK_NAMESPACE;`. The renderer template looks like this:

```cpp
// ZoomSDKRendererDelegate.h
#pragma once
#include <windows.h>
#include <cstdint>
#include <rawdata/rawdata_renderer_interface.h>
#include <zoom_sdk_raw_data_def.h>
#include <fstream>
#include <iostream>

using namespace ZOOM_SDK_NAMESPACE;

class ZoomSDKRendererDelegate : public IZoomSDKRendererDelegate {
public:
    // ... methods ...
};
```